**Q: The Claude API refused my `x-forwarded-for` header on a telemetry destination. Will spelling it `x_forwarded_for` get it through?**

It won't. For the reserved-name check, `_` in a header name counts as `-`, so `x_forwarded_for` is treated as `x-forwarded-for` and rejected in the same way.

The beta endpoint `POST /v1/organizations/telemetry_destinations` rejects reserved names in `headers`, the map of request headers that the API sends with every delivery to your OpenTelemetry collector. Examples of reserved names are `host`, `cookie` and `user-agent`, along with names that start with `content-`, `proxy-`, `x-forwarded-` or `anthropic-`. These are examples, so other names may be reserved too. The parameter is typically used for the collector's authentication header, such as `authorization`.